A deterministic rule engine runs against typed fields, both the ones in the extraction schema and the model-judged (derived) ones that the ruleset adds. The Claude Cookbook guide "Content policy enforcement with Claude" gets them by merging both groups into one output schema and having the Claude API enforce it. The Python `messages.create` call sends `model=EXTRACTOR_MODEL`, a system prompt, and user content of `[image_block, {"type": "text", "text": prompt}]`. The enforcing feature is structured outputs, set through this argument:

```python
output_config={"format": {"type": "json_schema",
                          "schema": build_extraction_schema(schema, derived_fields)}}
```